**I've used Terraform for years. Surely I can create an Anthropic workspace and its agents in one apply if I get the dependency order right?**

Ordering won't solve it. The Anthropic Terraform provider (`anthropics/anthropic`, in beta) signs in before it plans, and the credential decides which workspace it acts in. A single `terraform apply` therefore can't both create a workspace and manage Managed Agents resources inside it.

Split the work into two configurations. The first creates the `anthropic_workspace`. The second runs with a credential for that new workspace and sets `workspace_id`, so the provider stops if the credential acts anywhere else. On the Claude API, with both variables declared:

```hcl
provider "anthropic" {
  organization_id = var.organization_id
  workspace_id    = var.workspace_id
}
```